To see which rate limits apply to one particular workspace in a Claude API organization, put that workspace's ID into the request path and send a GET request. The path has the form `/v1/organizations/workspaces/{workspace_id}/rate_limits`, where `{workspace_id}` is replaced by the ID string. The workspace ID travels in the path, while filtering and paging are controlled by optional query parameters. This beta operation is named List Workspace Rate Limits.